**Keeping a package mirror available to members**

An Owner who tightens network settings for Claude Science on a Team or Enterprise plan should first consider whether members rely on a package mirror in Cowork tasks or in the virtual machine on their computers. The same two settings govern those places as well, namely **Domain allowlist** and **Additional allowed domains**. Where such a mirror is in use, its host should remain listed in **Additional allowed domains**.